Claude Models on Google Cloud (Google managed) has an endpoint step in the Messages API migration to Claude Opus 5.6. If you call the model through that offering, use a global or multi-region endpoint. The step is listed for three starting models: Claude Opus 4.6, Claude Opus 4.5, and Claude Opus 4.1. It comes in addition to confirming that your platform offers Claude Opus 5.6 and updating the model ID to `claude-opus-5-6`.